`Proxy refused to open a tunnel: 403`, seen in a Claude Code session during setup of the self-hosted Agent Proxy, has as one cause that Anthropic refuses the proxy for your organization. Run the diagnostic command and read its `API:` line:

```
claude self-hosted-agent-proxy doctor
```

A related setup error is a 403 saying that something is "not enabled for this organization". For that one, contact your Anthropic account team about the organization that the key belongs to.